**Promptable offerings resemble general API access**

In a promptable offering on Claude Platform, your own customers (end customers) hold something close to general API access to Claude, and they decide what it is used for. For that reason, every one of them has to be eligible for Enterprise Frontier Safeguards (EFS) at the point when you first serve them with EFS. Eligibility for zero data retention (ZDR), which is available on certain models, follows the same rule. End customers who aren't eligible can still be served with standard data retention and human review.